**Q: Claude API returns 400 when my last message is a system reminder with `clear_at` and `cache_control`. Why?**

A `role: "system"` message with `clear_at: "next_user_message"` can't be cached, and the API rejects a `cache_control` marker on it with a 400. Move the cache breakpoint (the `cache_control` marker) to the user turn just before the reminder:

```json
"messages": [
  {"role": "user", "content": [
    {"type": "text", "text": "Run the next step.", "cache_control": {"type": "ephemeral"}}
  ]},
  {"role": "system", "content": "Report progress briefly.", "clear_at": "next_user_message"}
]
```

The `clear_at` field itself needs the beta `mid-conversation-system-clear-at-2026-08-21`, and it's limited to the models and platforms where mid-conversation system messages are available, which excludes Claude Sonnet 5.